`mcp_servers:` on `client.beta.agents.create` declares the MCP servers available to an agent in Claude Managed Agents. In the Ruby SDK each entry is a hash with `type: "url"`, a `name` and a `url`. The declaration is paired with an `mcp_toolset` entry in `tools`, whose `mcp_server_name` repeats the server's `name`. Here both use `"github"`.

```ruby
agent = client.beta.agents.create(
  name: "GitHub Assistant",
  model: :"claude-opus-5-6",
  mcp_servers: [
    {
      type: "url",
      name: "github",
      url: "https://api.githubcopilot.com/mcp/"
    }
  ],
  tools: [
    {type: "mcp_toolset", mcp_server_name: "github"}
  ]
)
```